One parameter asks for 20 hex characters, so a developer at a parcel-locker company is about to generate a random string for her customer's storage stack. A random value will not work.

`RoleDigest`, in the Amazon S3 CloudFormation template for Enterprise Frontier Safeguards (EFS) on Claude Platform, makes the stack's role names its own. It belongs to one organization id, user profile ID and bucket name, and Anthropic cannot find the roles under any other value. Its 20 characters are digits and lower-case a to f, computed in bash or zsh:

```bash
printf %s 'anthropic-efs:<OrganizationId>:<UserProfileId>/<BucketName>' |
  sha256sum | cut -c1-20
```

On a Mac with no `sha256sum`, `shasum -a 256` takes its place. Her bucket has a `UserProfileId` (the customer's "uprof_" ID), so this command is required. For a bucket without one, drop `<UserProfileId>` and the colon before it, or take the value from the Claude Console.